**What happens after a version is allowed**

Allowing a skill or plugin version past Claude Enterprise's security scan has two immediate effects: members who have access can use that version, and the scan's banner goes away. The allow is tied to that one version. It doesn't exempt the skill or plugin from future checks, so the next version is scanned again by skill and plugin security scanning.